In Anthropic's claude-for-legal repository, the commercial-legal `stakeholder-summary` skill tells Claude how to count the escalations that were actually routed to approvers. Claude reads the review folder, or the matter folder, and looks for drafts matching this file pattern:

```
escalation-*.md
```

These drafts are produced by the plugin's `escalation-flagger` skill, and the ones that count are those created since the review was written. Each draft names one approver. This is the second step of the skill's escalation reconciliation, following the count of approvers named in the review memo.